**Confirmation handling is a client requirement on Bedrock**

A confirmation request is how a session asks for approval of a waiting tool call, and a client for Claude Managed Agents on Amazon Bedrock (beta) has to deal with it. The client either responds to the request or interrupts the session. Each confirmation travels in a request of its own. Existing code deserves a check here: the agent toolset's calls don't wait by default on the Claude API, so a client built for that platform might never have implemented this step.